**After deleting a test session in Claude Managed Agents, must I rebuild the agent, environment and vault before starting another?**

You don't. In Claude Managed Agents (beta), agents, environments, skills, vaults and memory stores are independent resources, and deleting a session leaves all of them as they were. The same holds for files you uploaded through the Files API. What disappears is the material that belongs to the session: its record, its events, its sandbox, and any files the session itself produced, which are removed permanently along with its filesystem. If the test generated output you want to inspect, download it before calling delete, after confirming that it shows in the session's file list.